A car-auction company has backends in C#, Java, Go, and PHP. Each one talks a seller through a vehicle's condition with `claude-opus-5` and needs every reply as a typed listing record instead of loose text.

All four use the SDK helper for message threads, a beta feature that stores the conversation on the server and sends only new messages on later turns. Structured output is set when the helper is created, and a later turn can't change it. The parsed result arrives differently in each language:

- **C#:** create the helper with `client.Beta.Messages.Thread<T>(...)`.
- **Java:** create it with `thread(...)` and `outputConfig(MyClass.class)`.
- **Go:** `Send` unmarshals into the struct that `Params.OutputConfig.Format.Schema` points to.
- **PHP:** `send()` sets `parsed` on the text blocks when `outputConfig` names a model class.

Each team should settle the listing's fields before the seller's first message.